**Got a Claude skill ID in hand. What can I do at that skill's own URL?**

Two things: fetch it or remove it. In the Claude Platform Skills API, `/v1/skills/{id}` addresses one skill by its ID. `GET` on that path is Get Skill, and `DELETE` on the same path is Delete Skill. For a skill whose ID is `skill_abc123`, the requests are:

```
GET    /v1/skills/skill_abc123
DELETE /v1/skills/skill_abc123
```

The URL is identical in both lines and only the method differs, so read the method carefully before running a hand-typed request. Work on the skill's versions happens one level further down, under `/v1/skills/{id}/versions`.